A wine importer's ordering tool has been pasting the whole stock spreadsheet into the chat message so that its agent can suggest reorders. The developer would rather hand over the file itself.

Claude Managed Agents supports this by mounting files into a session, which is one run of an existing agent in an environment. From PHP it takes two calls. First, `$client->files->upload(...)` sends the local file and returns an object with a file ID. Second, that ID goes into the `resources` argument of `$client->beta->sessions->create(...)`, paired with the path where the file should appear. The code needs PHP SDK 1.0.0 or later.

```php
use Anthropic\Beta\Sessions\BetaManagedAgentsFileResourceParams;
use Anthropic\Core\FileParam;

$file = $client->files->upload(
    file: FileParam::fromResource(fopen('data.csv', 'r'), contentType: 'text/csv'),
);

$session = $client->beta->sessions->create(
    agent: $agent->id,
    environmentID: $environment->id,
    asyncTools: ['type' => 'enabled'],
    resources: [
        BetaManagedAgentsFileResourceParams::with(fileID: $file->id, mountPath: '/data.csv'),
    ],
);
```